For data handling, the `web_fetch` tool carries one status for zero data retention (ZDR) and a different one for HIPAA. The tool, which lets Claude retrieve webpages and PDF documents, is eligible for ZDR, although restrictions apply to Covered Models, and versions `web_fetch_20260209` and later are by default not eligible for Legacy ZDR or EFS ZDR because they use dynamic filtering (Claude running code to filter fetched content). It is not eligible for HIPAA. Both statuses describe `/v1/messages` requests that use the `web_fetch` tool.